# Settings and MCP Configuration Compared in the Claude Code Base Action

The Claude Code Base Action (`anthropics/claude-code-base-action`) runs Claude Code in GitHub Actions and accepts two kinds of JSON configuration. One is Claude Code settings, and the other describes MCP servers, whose tools Claude Code can use. Both can be supplied as a file or inline, but they enter the workflow step at different places.

| | Claude Code settings | MCP configuration |
| --- | --- | --- |
| Entry point | the `settings` input | the `--mcp-config` flag within the `claude_args` input |
| From a file | `settings: "path/to/settings.json"` | `--mcp-config "path/to/mcp-config.json"` |
| Inline | a JSON string as the value of `settings` | a JSON string after `--mcp-config` |

The contents differ as well. Settings cover every Claude Code settings option, including `includeCoAuthoredBy` for co-authored-by in git commits, `hooks` for pre- and post-tool-execution hooks, `permissions` for tool usage, `env` for the session's environment variables, and `model` for overriding the default model.

MCP configuration has a narrower shape. At the top is an `mcpServers` object keyed by server name, and under each name are a `command`, an `args` array and an `env` object. The inline form puts that structure on a single line:

```yaml
- name: Run Claude Code with inline MCP config
  uses: anthropics/claude-code-base-action@beta
  with:
    prompt: "Your prompt here"
    claude_args: >-
      --mcp-config '{"mcpServers":{"server-name":{"command":"node","args":["./server.js"],"env":{"API_KEY":"your-api-key"}}}}'
      --allowedTools "Bash(git:*),Read,Glob,Grep"
    anthropic_api_key: ${{ secrets.ANTHROPIC_API_KEY }}
```

The key `env` therefore turns up in both formats. In settings it is a top-level option for the session, and in MCP configuration it belongs to a single server's entry.

One setting concerns MCP directly. `enableAllProjectMcpServers` is always set to `true` by the action, so that MCP servers work correctly.